A design studio keeps all its working notes in Notion. Its founder would like reports to land there too, but she worries that something her team wrote could be replaced.

Anthropic's small-business plugin covers this with the `notion` value of the `Output preference` line in the stored business profile. Under that preference, a skill creates the deliverable as a Notion page through the Notion connector, in the workspace location the owner chose, and says the preference is why. Creating a page counts as a write, so the plugin's style guide sets two safeguards: the skill names the destination before creating anything, and it never overwrites an existing page.

If Notion is not connected during a given run, the skill says so and falls back to the visual artifact, the plugin's default HTML page. It does not block the deliverable.